**bedrock-runtime user here. Supported models for Resumable Messages?**

Eleven Claude models are supported. On Amazon Bedrock (bedrock-runtime), Resumable Messages are in beta on the Messages API for Claude Fable 5.2, Claude Mythos 5.2, Claude Fable 5.1, Claude Mythos 5.1, Claude Fable 5, Claude Opus 5.5, Claude Opus 5, Claude Opus 4.8, Claude Sonnet 5.5, Claude Sonnet 5, and Claude Haiku 5.5. With this feature, one assistant turn spans several requests by way of a resumption token.

Two conditions apply to every model on that list. On bedrock-runtime the feature works through InvokeModel only, not Converse, and it isn't offered in AWS GovCloud.